**Q: Say I just ask the S&P Global funding-digest skill about AI and don't name anyone. Which companies does it begin with?**

It begins with the AI / Machine Learning seeds, the starter companies listed in the skill's Sector Seed Companies Reference in anthropics/financial-services. There are sixteen: OpenAI, Anthropic, Databricks, Scale AI, Cohere, Hugging Face, Mistral AI, xAI, Perplexity AI, Runway ML, Together AI, Character.ai, Groq, Stability AI, Aleph Alpha and Magic AI. The list sits under the Technology / Software sector. The reference treats these names as starting points, to be expanded with `get_competitors_from_identifiers` and validated with `get_info_from_identifiers`.